**Old conversations reappearing in Claude for Word**

*I opened the Claude pane in Word and last week's chat popped back up. How do I get a blank one? And what happens if I save a copy of the file?*

That is expected. When you open the Claude for Word pane in a document where you used it before, it reopens your most recent conversation in that document and shows a notice saying so. Select "New chat" to start a fresh conversation.

Copies behave differently. In a copy of the document, or in the same document under another name or in another folder, the pane offers that earlier conversation instead of reopening it automatically. Select "Continue" to pick it back up.